`managed-agents-2026-04-01` is a Claude API beta name that illustrates the usual convention, `feature-name-YYYY-MM-DD`. Its first part, `managed-agents`, names the feature, and `2026-04-01` gives the date on which the beta was released. `mcp-tunnels-2026-06-22` splits in the same way. Names like these go in the `anthropic-beta` header to enable experimental features. The convention is typical, not guaranteed, so send the exact name that the feature's documentation gives.

```http
anthropic-beta: managed-agents-2026-04-01
```